Which file actions does a handler have to support? That was the first question from a developer making a tabletop campaign organizer, where Claude maintains session notes and character sheets stored as text files.

For the Claude API's text editor tool (`text_editor_20250728`), there are four. The value of `tool_use.input.command` is `view`, `create`, `str_replace` or `insert`. The tool is client-executed, so the organizer implements all four. Each takes a `path`, which is untrusted model output and must be validated against the project root before anything executes. One check ahead of the dispatch covers every command, as in this Python sketch:

```python
def handle_editor(tool_input):
    path = check_inside_root(tool_input["path"])
    handlers = {
        "view": do_view,
        "create": do_create,
        "str_replace": do_str_replace,
        "insert": do_insert,
    }
    return handlers[tool_input["command"]](path, tool_input)
```

`check_inside_root` and the `do_` functions are the application's own code.